**Skills over MCP (`io.modelcontextprotocol/skills`)**

Skills over MCP is an official extension of the Model Context Protocol (MCP). With it, a client can discover skills and read their instructions and supporting files. The extension's identifier is `io.modelcontextprotocol/skills`. Skills over MCP is opt-in, as all MCP extensions are, so a client uses it only if the client and the server each declare support in the `extensions` field of their capabilities.